A transcript request for a session that runs in the cloud can fail even when the `cse_...` ID is correct. The session might not have started yet (`status` is `pending`, and there is no transcript), it might have been deleted, or its organization might be outside the key's reach. An ID that never existed fails the same way. For all of these, the Claude Compliance API endpoint `GET /v1/compliance/apps/sessions/remote/{session_id}/messages` sends a 404 `not_found_error` reading `Remote session not found.`